**Our environment has broad web access, but Claude Tag refuses `/admin` on a host where we only allowed `^/docs/`. Nothing blocks it, so why?**

Limiting the host is enough. In an Anthropic-hosted environment, when no domain entry or Bundle credential matches a request, Agent Proxy looks at the host. If an allow entry limits that host to some methods or paths, the request is refused, whichever level (channel, workspace, Slack defaults or wider) holds the entry. Your `^/docs/` pattern is such a limit.

An allow entry for `*`, or one limited only by port, doesn't cause this refusal. For any other host, the environment's network access setting decides. The Claude Tag API for these entries is in beta, for Claude Enterprise only.